Hana manages a dog-grooming salon. Her customer records in ActiveCampaign carry extra details she added herself, such as each pet's name, and some customers gave her only a phone number. She wants to know whether the Claude connection has anything for either.

Details added beyond the standard ones are custom fields, and the ActiveCampaign connector for Claude includes two custom-field tools:

```
list_contact_custom_fields
get_contact_custom_field
```

Its page in the Claude marketplace also shows two tools at the top of the tool list:

```
get_profile
is_phone_only_contacts_enabled
```

The first pair is what relates to Hana's pet-name field. For her customers with only a phone number, the name to notice is `is_phone_only_contacts_enabled`. The marketplace page gives these four tools by name.